**Allowlist and denylist URL entries in Claude Code cloud sessions**

MCP allowlist and denylist entries that name a claude.ai connector's URL may not match in a Claude Code cloud session. The cloud host passes connectors (MCP servers from claude.ai) into the session and can do so under a different URL. To block connectors in cloud sessions, use an allowlist limited to managed settings, and list in it only your own servers, identified by `serverUrl` or `serverCommand`. Server-managed settings are one place to put that allowlist.